**Counting work that happens outside claude.ai projects**

Some work in a Claude Enterprise organization never belongs to a claude.ai project: a standalone chat, a Claude Code session, a Cowork session. That work can still carry a label such as a cost code and be counted together with project usage in a Usage and Cost Analytics API report. The labels that make this possible are called chat and session tags. Eligible Claude Enterprise organizations can include them in reports as a beta feature.